**What happens to chats when nobody has configured anything**

A research analyst at a logistics company copies his Claude conversations into a notes file each month because he assumes that they expire on their own. His employer uses the Claude Enterprise plan, and he has never asked whether a time limit exists.

On the Enterprise plan, chat and project data is retained indefinitely by default. A time limit applies only when the organization has set a custom retention period through custom data retention controls, the Enterprise feature that manages how long Claude stores conversations and projects.

The analyst can settle the question by asking a Primary Owner or Owner, the roles that set these periods. If no period has been set, the default of indefinite retention holds. If one has been set, data past that period is permanently deleted and cannot be recovered.